A test engineer runs sessions from a Linux server with no webcam and wants other participants to see pictures that her program generates.

The Zoom Video SDK supports this with a virtual video source. According to the Zoom plugin's Linux Video SDK guide, a class implements `IZoomVideoSDKVideoSource` with five methods: `onInitialize`, `onStartSend`, `onStopSend`, `onPropertyChange` and `onUninitialized`. The first supplies the `IZoomVideoSDKVideoSender*`, which the class stores because it sends frames through that object later.

```cpp
void onInitialize(IZoomVideoSDKVideoSender* sender,
                 IVideoSDKVector<VideoSourceCapability>* caps,
                 VideoSourceCapability& suggest) override {
    sender_ = sender;
}
```

Timing matters for the second step. The instance, called `VirtualCamera` in the guide, is assigned to `session_context.externalVideoSource` before joining the session:

```cpp
session_context.externalVideoSource = new VirtualCamera();
```

She loads or generates YUV420 frames herself and sends them once `onStartSend` runs.